**Can a webhook launch my workers?**

*We trigger workers by webhook for self-hosted sandboxes and want the same design with our self-hosted Claude Managed Agents server. Where do I register the hook?*

That design won't carry over, because a self-hosted Claude Managed Agents server sends no webhooks. Webhook-triggered workers are the one exception. Otherwise you run workers as you do for self-hosted sandboxes, with the same `ant beta:worker` commands and SDK workers.

Check first whether you need workers of your own at all. The quickstart stack creates an environment named `compose-sandbox` and runs its workers. The Helm charts for Kubernetes do the same with an environment named `default`. If those workers cover your needs, there's nothing more to set up.